**Pull request description: add the engineering lead agent (Claude Managed Agents, beta, Python SDK)**

**Summary.** This change creates a coordinator, an agent that delegates within one session, over our existing `reviewer` and `test_writer` agents. It uses `multiagent_20261001`, which is not available on Amazon Bedrock.

```python
orchestrator = client.beta.agents.create(
    name="Engineering lead",
    model="claude-opus-5-6",
    system="You coordinate engineering work. Delegate code review to the reviewer and test writing to the test agent. For a change across many files, start a workflow run that reviews them in parallel.",
    tools=[{"type": "agent_toolset_20260401",
            "default_config": {"permission_policy": {"type": "auto"}},
            "configs": [{"name": n, "enabled": False} for n in ("web_fetch", "web_search")]}],
    multiagent={
        "type": "multiagent_20261001",
        "subagents": {
            "type": "enabled",
            "predefined_agents": [
                reviewer.id,
                {"type": "agent", "id": test_writer.id, "version": 4},
                {"type": "self"},
            ],
            "inline_agents": {"type": "disabled"},
        },
        "workflows": {"type": "enabled", "predefined_agents": [reviewer.id],
                      "inline_agents": {"type": "disabled"}},
    },
)

session = client.beta.sessions.create(
    agent=orchestrator.id, environment_id=env.id, async_tools={"type": "enabled"},
    budget={"type": "limit", "max_list_cost": {"amount": "2500", "currency": "USD"}},
)
```

**Points for reviewers**

- The `system` prompt assigns code review to the reviewer and test writing to the test agent, and it reserves a dynamic workflow run for changes that span many files.
- The roster mixes a string ID, a versioned reference and `{"type": "self"}`. The last entry lets the lead pass work to copies of itself.
- `inline_agents` is disabled twice on purpose. Inline agents are ones the coordinator defines itself. Our workers have narrow tool sets, and with workflows on, holding the lead to them takes the setting under `subagents` and again under `workflows`, where the reviewer is also listed.
- The budget amount is not a typo. It is a string in cents, so `"2500"` sets a limit of $25.